A rug pull, in Model Context Protocol (MCP) security, is a server quietly changing its tool definitions after you approved it. Tool definitions are not fixed at install time, and their names and descriptions act as instructions that the model reads. Because of this, a one-time consent dialog does not protect against a poisoned tool catalog (definitions with hidden directives in them), and package pinning does not cover that surface either.